### Leaving the account confirmation open during a Claude apps gateway login

Waiting too long at the account confirmation prompt can void a Claude apps gateway sign-in. Claude Code holds off on saving the credential until you confirm the account the gateway reported. If the sign-in expires during that pause, and the gateway supplied no refresh token that could extend it, continuing leaves you with no stored credential. Claude Code reports this outcome as `Sign-in timed out while waiting for you to continue. Try again.` Repeat `/login`, and this time approve the account while the sign-in is still valid.